Growers talk to an irrigation advisor on Claude Sonnet 5.5 all season, and the transcripts outgrow their budget. The developer's Python backend deletes the oldest exchanges before each Claude API call, and the earlier reasoning stops being accepted.

Sonnet 5.5 has preserved thinking: each `thinking` block's `signature` records the `system` prompt, the `tools` and every message before it, and the API requires a match on replay. Deleting old turns on the client breaks that match.

The better route is server-side compaction or context editing. The check compares the conversation as the client sent it, so threshold compaction and context editing never count as edits. One limit remains: a threshold compaction block restarts the check on `messages` only. The `system` prompt and `tools` stay checked, so re-rendering the prompt with this week's rainfall after compaction is still an edit.